**Attaching our own key to a workspace is just an encryption setting, right? Nothing else moves?**

Something else does move. On Claude Models on Google Cloud (Anthropic managed), attaching a customer-managed key to a workspace turns on Access Transparency for that workspace. Access Transparency records Anthropic personnel access to the data it covers, and you can't turn it off afterward.

There is also a prerequisite. Before you can use your own key with Enterprise Frontier Safeguards (EFS, in beta), customer-managed keys must be turned on for your organization. An Organization Admin attaches the key in the Claude Console. Your own key is optional: a workspace without one uses an Anthropic-managed key.